# Design note: what express admin setup asks of our authorization server

**Context.** Our Claude connector supports Enterprise Managed Auth, offered on Claude Team and Enterprise plans. Express admin setup lets a customer's administrator click **Connect** in Claude's auto-connect setup and approve one consent screen, after which Claude sends us the issuer URL to trust.

**Metadata.** When **Connect** is missing, metadata is the place to look. It should list the `ema_issuer:manage` scope. A server that uses Claude's Client ID Metadata Document also lists `none` in `token_endpoint_auth_methods_supported`.

**Authorize endpoint.** Claude opens with `response_type=code`, our registered `client_id`, and `redirect_uri=https://claude.ai/api/mcp/auth_callback`. It requests `scope=ema_issuer:manage`, sets `resource` to the MCP server's URL, and adds an opaque `state` plus a PKCE `code_challenge` with `code_challenge_method=S256`. We match the client ID and redirect URI in full.

**Token endpoint.** The response to Claude's code exchange carries one extra field, `ema_setup_endpoint`, and no refresh token:

```json
{
  "access_token": "setup-access-token",
  "token_type": "Bearer",
  "expires_in": 300,
  "scope": "ema_issuer:manage",
  "ema_setup_endpoint": "https://auth.example.com/ema/trusted-issuer"
}
```

**Refusals at the setup endpoint.** A rejected request alters no workspace settings. The reply is a `4xx` status with `error` and `error_description`, and since Claude shows these to the administrator, we write the description for that reader. Two cases have set values:

| Situation | `error` |
|---|---|
| The user isn't an administrator of the workspace | `access_denied` |
| A different customer's workspace already registered the issuer | `issuer_in_use` |